`client_id` is an option under the `agent_identity.wag` setting in some releases of self-hosted Claude Managed Agents. The parent setting belongs to workload authorization grants (WAG, in beta), which let the server get an OAuth access token for each agent. A release that lacks `client_id` under `agent_identity.wag` can't start if `client_id` is set, so check for it before rolling back an upgrade.